`client.beta.organization.spend_limits.effective.list` in the Python SDK returns the spend limit that currently applies to Claude Enterprise members. Call it before a temporary raise with the Spend Limits API, and record the result for the rollback. On rows where `scope.type == "user"`, read `scope.user_id`, `period_to_date_spend` and `amount`. A null `amount` means the member is unlimited.

```python
client = anthropic.Anthropic()

effective_limits = client.beta.organization.spend_limits.effective.list(
    user_ids=["user_01AbCdEfGh"], period=["monthly"]
)

for effective_limit in effective_limits:
    scope = effective_limit.scope
    if scope.type == "user":
        amount = effective_limit.amount or "unlimited"
        print(f"{scope.user_id}: {effective_limit.period_to_date_spend} of {amount}")
```